**Claude Code Base Action: pull request process**

Claude Code Base Action, the GitHub Action for running Claude Code in workflows, has a six-step pull request process. The contributor creates a new branch from `main`, commits the changes, runs tests and formatting checks, pushes the branch and opens a pull request, ensures all CI checks pass, and requests review from maintainers. The contributing guide gives these example commands:

```bash
git checkout -b feature/your-feature-name
git add .
git commit -m "feat: add new feature"
bun test
bun run typecheck
bun run format:check
git push origin feature/your-feature-name
```